**Q: A colleague told me Coinbase aims for 99.99% availability. Is that the figure?**

The figure is higher than that: 99.9999%, with four nines after the decimal point. Varsha Mahadevan, Senior Engineering Manager at Coinbase, gave both the number and the reason in Anthropic's case study on Coinbase's use of Claude: "In our industry, it's essential that customers have uninterrupted access to their funds. We're committed to achieving 99.9999% availability for near-constant uptime and reliability." Mahadevan's wording describes a level of availability that the cryptocurrency exchange is committed to achieving.